The `export ANTHROPIC_AUTH_TOKEN` command from an `ant` CLI admin session doubles as the token refresh. Interactive tokens for the Claude Admin API are short-lived, so when requests start returning 401, run it again:

```bash
export ANTHROPIC_AUTH_TOKEN=$(ant auth print-credentials \
  --profile admin --access-token)
```

Should requests still return 401, rerun the `ant auth login` command that you used for the session, then run the export once more.